Scheduling meetings, deciding priorities, and coordinating members are jobs that each Working Group and Interest Group in the Model Context Protocol (MCP) project does for itself. The shared rules around those jobs, namely the charter template, decision rights, and meeting requirements, are inherited from a common framework. That framework comes from the Governance Working Group, which is also where an Interest Group sends a governance question.